A news-briefing app has a Priority Tier commitment, and its developer expected the monthly cost report to be empty. Charges show up anyway, growing on days with big stories, when Claude searches the web often and traffic spikes.

Two rules explain the charges. The commitment covers token cost for the requests served under it, but web search on those requests is billed at the standard rate. Requests beyond the committed capacity are served and priced at the standard tier, so their tokens do cost money.

The Usage and Cost Analytics API (beta) separates the two causes. In the Python SDK:

```python
client = anthropic.Anthropic()

rows = client.beta.organization.analytics.cost.list(
    starting_at="2026-09-01T00:00:00Z",
    ending_at="2026-10-01T00:00:00Z",
    group_by=["service_tier", "cost_type"],
)

for row in rows:
    print(row.group.service_tier, row.group.cost_type, row.cost.amount)
```

Rows with `cost_type` of `web_search` hold the search charges, in cents.